Two passes out of three is a failure for a Claude Enterprise MCP tunnel release, and that release must stay undeployed. The required count is three, one each for `tunnel-client`, `tunnel-gateway` and the Helm chart. With a full count, the deployment refers to those same verified digests, and a team that uses a private registry copies the release there. The count comes from cosign, the tool that checks each artifact's signature and provenance.